**Worked example: a tutoring session that gets harder halfway through**

A tutoring app built on the Claude Messages API keeps one long conversation per student and relies on prompt caching to reuse prefixes from earlier turns. The first twenty turns are quick vocabulary checks at `low` effort, where effort is the setting for how many tokens Claude spends on a response. Then the student asks for help with a long proof, and the developers want `high` for the remaining turns.

*Route 1: edit the top-level value.* The next request carries `output_config={"effort": "high"}`. This value governs the whole request and also shapes the rendered prompt, so changing it from one request to the next can invalidate the prefixes cached from earlier turns. All or part of the cache may be lost.

*Route 2: per-message effort.* The app adds a `system` message to the `messages` array that sets the new level and leaves the top-level value untouched. The prompt cache survives, but the model has to support this feature.

*Applying it.* Claude Sonnet 5.5 supports per-message effort on supported platforms, so an app on that model takes Route 2. One exception matters: with `thinking: {"type": "between_tools"}`, the setting for responding without thinking first, a per-message `output_config.effort` at a different level returns a 400 error. The app stays on adaptive thinking to vary effort by turn.

*If the model lacked per-message effort.* Only Route 1 would remain. Because this app depends on caching across a long session, the developers would choose one level at turn one and hold the top-level value fixed.